Live dockets from federal and state courts can be researched in Claude alongside US case law, statutes and regulations. Docket review includes PACER dockets and filings together with those of state courts. These capabilities come from Midpage Legal Research, a plugin offered in the Claude marketplace that works only for users who hold a Midpage account.